**I sent `user.interrupt`, the call returned, and the session is still `running`. Did it fail?**

A returned call only tells you that the events were queued. In Claude Managed Agents (beta), the interrupt takes effect later, when the agent applies it. Until then the session's status remains `running`, and the interrupt's `processed_at`, the timestamp set when an event finishes processing, remains null (`None` in Python).

The delay depends on what the agent is doing. A model response that is in progress stops immediately. With tool calls running, applying the interrupt can take longer.